**What string should my runbook list for a cross-organization Messages call from a sandbox?**

*Our agent's script summarizes files by calling the Messages API with a key from our company's other Claude organization. It runs in a Managed Agents cloud sandbox, `limited` networking. What will the failure look like?*

Expect a 403 error with this message:

```text
Access restricted by network policy. Contact IT Administrator.
```

The key can be valid and `api.anthropic.com` can be an allowed host, and the call is still rejected, because the key belongs to an organization other than the one running the session. Before December 14, 2026, the Claude API accepts this call, so you may not have seen the error yet. Managed Agents is in beta. Move the call out of the sandbox before that date.